A DevOps team has Claude run a deployment tool that identifies itself with a client certificate. After an admin approved the deployment server's host, the tool began to fail. A container tool that sends its own authorization to `ghcr.io` broke after a similar approval.

Both approvals were Claude Tag allow entries, the Bundle rules that permit requests to listed hosts (the Claude Tag API is in beta, for Claude Enterprise organizations). Agent Proxy, which handles the requests that such entries govern, decrypts traffic to an allow entry's hosts. Client certificates and certificate pinning break under that decryption, so tools depending on either can fail.

The second failure has another cause. For some Anthropic and GitHub hosts, `ghcr.io` among them, Agent Proxy also strips an `Authorization` header that Claude set itself. Before adding an allow entry, the team should check whether its tools rely on any of these mechanisms for that host.